An IT administrator reads a review of a file viewer that lists "process memory" as the thing at risk, and can't explain to colleagues why that should worry them. The owner interview in the Claude Cookbook's vulnerability detection agent (April 22, 2026; Claude Agent SDK, Python) translates such findings into concrete stakes. It is a second turn in which the agent refines its code-only threat model using the application owner's answers.

In the sample run, `claude-opus-4-7` learned that the practice CLI `canary` runs unsandboxed as the invoking user, and the assets table in `THREAT_MODEL.md` changed. It gained the invoking user's account (home directory, SSH keys, browser profile, cloud tokens) and host integrity (user-writable persistence locations such as crontab, `~/.bashrc` and `~/.config/systemd/user`), both rated high sensitivity. The input file was marked low sensitivity as data but named the primary attack vector.